Raj is prototyping a study aid with Claude and LangChain in Python. His plan was to let the model write freely, then cut the text after the tool request and pull out the pieces with regular expressions.

Two stages of the LangChain XML agent in the Claude Cookbook tutorial "Claude RAG agents with LangChain v1" (March 14, 2024, `langchain` 0.1.11) cover those jobs. `llm.bind(stop=[...])` tells the LLM when to stop generating, and `XMLAgentOutputParser` parses the agent's output afterwards. The import is:

```python
from langchain.agents.output_parsers import XMLAgentOutputParser
```

The stages are the last two lines of the agent's chain:

```python
    | llm.bind(stop=["</tool_input>", "</final_answer>"])
    | XMLAgentOutputParser()
```

The first stop string is the closing tag of a tool's input, and the second is the closing tag of the final reply. In the tutorial, `llm` is a `ChatAnthropic` connection to `claude-opus-5-5`.